One model is offered under two names, and verification status determines which name to use. An organization that has not been verified through one of Anthropic's verification programs calls `claude-fable-5-2` (Claude Fable 5.2). A verified one, through the Cyber Verification Program for instance, can use the other name, where per-token pricing, limits, capabilities and API behavior are identical, down to the every-account check on edited conversation history. That restricted name is Claude Mythos 5.2, `claude-mythos-5-2`.